**`registerAppTool`**

`registerAppTool`, imported from `@modelcontextprotocol/ext-apps/server`, registers an MCP App tool that carries the `_meta.ui.resourceUri` field. In this TypeScript example it receives the `McpServer` instance, the tool name, a definition and an async handler. When the host calls the tool, the UI is fetched and rendered, and the tool result is passed to that UI upon arrival.

```typescript
const resourceUri = "ui://get-time/mcp-app.html";

registerAppTool(
  server,
  "get-time",
  {
    title: "Get Time",
    description: "Returns the current server time.",
    _meta: { ui: { resourceUri } },
  },
  async () => ({
    content: [{ type: "text", text: new Date().toISOString() }],
  }),
);
```